A retired schoolteacher in Utrecht suspects that she pays too much for the electricity and gas in her flat. She already uses Claude for letters and planning, and she wonders whether she can look at other contracts in the same conversation.

Overstappen.nl is a plugin in the Claude marketplace made for this job. According to its listing, it helps users compare Dutch energy contracts directly in their chat. The listing is written in Dutch and carries the tagline "Vergelijk en bespaar op je vaste lasten", which translates as "compare and save on your fixed costs". The contracts it names are Dutch ones, which matches her situation.

To start, she opens the Overstappen.nl page at https://claude.com/marketplace/plugins/overstappen-nl and chooses the "Add to Claude" link, which opens in a new tab.